Two questions are holding up a developer at an airline catering company, whose kitchen planners ask Claude for meal counts through a Claude Enterprise MCP tunnel. The first is which options the Helm chart and the proxy accept, since guessing at `values.yaml` keys has gone badly. The second is how long each credential lasts before it needs attention.

Each question has its own reference page in the Claude Enterprise MCP tunnels documentation.

- **Configuration** covers proxy settings and chart values, so it answers the question about options.
- **Limits and credentials** covers credential lifetimes and maximums, so it answers the question about expiry and about how many of something a tunnel allows.

Some tasks touch both topics. Choosing `gateway.replicaCount`, which is 2 by default, means setting a chart value while keeping all installs to a total of at most three tunnel clients.